Update triggers in the Claude Cookbook's instant compaction pattern decide when the session memory, a background summary of the conversation, is written and refreshed. The first summary is generated after the initial soft token limit is passed. From then on there are two options: trigger an update after every subsequent turn, or trigger one periodically at natural breakpoints. The Python recipe "Session memory compaction" gives every ~10k tokens or 3+ tool calls as examples of such breakpoints.